Maria coordinates volunteers at a small food bank. When the organization got Claude, the director handed her the admin login because she is "good with computers." She has no IT background and wonders whether any training is meant for someone in her position.

Anthropic's webinar "Claude IT Setup for Nonprofits" names her case directly. It is described as a working session for the person who administers Claude at a nonprofit, and that person can be an IT lead, someone in Security, or "the staffer who ended up with the admin login." The webinar is available on demand. Its featured speakers are Aarushi Karandikar, Applied AI at Anthropic, and Steve Simon, Member of Technical Staff at Anthropic. For Maria, the practical step is to watch the session, which walks the full setup path and shows where each control lives in the admin console.